**Does `/research` in Anthropic's Customer Support plugin just look up one knowledge base article and repeat it?**

No, it does multi-source research. The `/research` command takes a customer question or topic and synthesizes information from several sources, with confidence scoring attached to the result.

The plugin's README illustrates it with this prompt:

```
/research Does our platform support SSO with Okta?
```

In that illustrative example, Claude searches docs, the knowledge base, previous conversations and web sources. It then combines what it finds into an answer that carries a confidence level and source attribution, so the support agent can see how sure the answer is and where it came from.